**`url_policy` / `urlPolicy`: what it checks**

`url_policy` (TypeScript: `urlPolicy`) is the function you pass to the browser toolset, a beta class in Anthropic's Python and TypeScript SDKs, to allow or refuse addresses. Its reach is narrow: it examines only the URL in a `navigate` call. A link that Claude clicks, a form it submits, a redirect, or an image or script on an allowed page can still contact a host that the policy would have refused. Blocking those hosts is the job of egress rules, the outbound network restrictions on the browser's container.